**Q: What should the Google Cloud workload identity provider look like for Claude Tag federation? And in the Claude console, can I just type a short name for the provider?**

A short name won't work. In Claude Tag's federated agent access, the **Workload identity provider** value you enter in the console must be the provider's full resource name, because that name is the audience of the token Claude presents.

On the Google side, confirm these settings on the provider:

- The issuer is `https://identity.anthropic.com/agents`.
- The attribute mapping sets `google.subject` to `assertion.sub`.
- The mapping also sets `attribute.org` to `assertion.tenant` if your attribute condition or grants use `attribute.org`.

Check all of these when Claude reports `injection failed` with HTTP 502.